**What `roles` may contain when other organizations share your provider**

`roles` entries are the only thing keeping outsiders off a self-hosted Claude Managed Agents server if the identity provider has one `issuer_url` for all its customers. Write each `group` as a quoted value that only your own callers hold, with no `*` or `?`, delete every other entry, and leave `default_role` unset.

```yaml
roles:
  - group: "<value only your callers hold>"
    role: user
```

One exception applies: if your own authorization service replaces the built-in roles, the server doesn't read `roles`, and that service must refuse outsiders.